**Contextualized chunk**

A contextualized chunk is the unit that contextual retrieval stores in a RAG (retrieval-augmented generation) pipeline. It is formed by combining two parts: the short context snippet that Claude generates to place a chunk within its document, and the original chunk itself. The combined text is then used in both search indexes, namely the vector index and the BM25 index (BM25 being a keyword-based ranking method).